Two similar strings appear in a TypeScript request that wants the Claude API to summarize earlier context automatically, and they are easy to swap by mistake. The one with hyphens is the beta flag and belongs in `betas`. The one with an underscore is the edit type.

```typescript
const response = await client.beta.messages.create({
  betas: ["compact-2026-01-12"], // flag: hyphens
  model: "claude-opus-5-6",
  max_tokens: 16000,
  messages,
  context_management: { edits: [{ type: "compact_20260112" }] }, // edit: underscore
});
```

The request sends both. This beta feature is compaction, available on Fable / Mythos 5/5.1/5.2, Opus 4.6+ and Sonnet 4.6+, and its edit is requested through `context_management`.